**My migration files are scattered across many folders. Is placing a skill inside each folder the only way to limit where a Claude Code skill applies?**

Placement is one option, and file patterns are another. A skill's `SKILL.md` frontmatter accepts a `paths` field that takes glob patterns, and Claude loads the skill automatically when it works with files that match.

This fits a skill that lives in the repository root's `.claude/skills/` but concerns only certain files. For your case, write a single database-migration skill at the root and give its `paths` field the glob `**/migrations/**`. Placement still suits skills tied to one package or subsystem, such as those in `packages/api/.claude/skills/`.